**Recommended setup for groups and custom roles on a Claude Enterprise plan**

The recommended setup for controlling member access with groups and custom roles has six steps, done in this order:

1. Create custom roles in Organization settings > Roles.
2. Create groups in Organization settings > Groups, or sync them from your identity provider.
3. Assign custom roles to the groups.
4. Add members to the appropriate groups.
5. Set each member's organization role to Custom.
6. Enable, at the organization level, any features you want to control per group.

Each member's effective permissions then come from their group memberships and the custom roles assigned to those groups. Finish steps 1–5 before step 6.